Priya builds an internal admin screen for a logistics firm. She needs a dropdown that shows every memory-related tool her team's agent can be configured with, and she wants the spellings to match the API exactly.

In Claude Managed Agents on Amazon Bedrock, those spellings come from the memory tool identifier type, `BetaManagedAgentsMemoryToolName`. It has seven values:

```
"memory_list"
"memory_read"
"memory_search"
"memory_write"
"memory_str_replace"
"memory_append"
"memory_delete"
```

Her dropdown therefore needs seven options. The same type is used for the `name` and `type` fields of both memory tool configuration objects, `BetaManagedAgentsMemoryToolConfig` and `BetaManagedAgentsMemoryToolConfigParams`, so whichever option a colleague picks can go straight into the `name` field of a configuration entry.